The longest listed duration in the Claude Academy catalog is 9 hr, and it belongs to a course on developing with the Claude API. That time covers 67 lessons, with 8 quizzes and a completion badge attached. A developer will find it in the "Build with the API" group under the title "Building with the Claude API".